**Q: Before I swap Claude Haiku 4.5 for Claude Haiku 5.5, which request fields should I grep for that will get rejected?**

Three things in Claude Haiku 4.5 code return a 400 error on Claude Haiku 5.5:

1. `budget_tokens`, which Claude Haiku 4.5 uses for manual extended thinking. Claude Haiku 5.5 supports adaptive thinking only.
2. An assistant prefill, meaning a request that supplies the start of the assistant's reply.
3. Sampling parameters set to non-default values.

The third item is stricter on one API version. With `anthropic-version: 2026-10-21`, Claude Haiku 5.5 rejects any sampling parameter value, even the default one. Resetting those fields to their defaults won't help there, so remove them from the request. These are the 400-returning fields, but the migration has other breaking changes too, covering computer use and replayed thinking blocks.